When a file that should be denied passes in a claude.ai chat, first rule out two test mistakes: uploading before roughly a minute has elapsed since enforcing started, and using a plain text or code file that might receive no file check. Next review **Recent errors**, the AI security server's rules, **Enforce verdicts**, **Mode**, **Requests inspected (%)**, and **Who is inspected**. A refused upload together with a deny in the server's records confirms that the beta file checks of Inference hooks are enforcing for the Claude Enterprise organization.